**Connecting through an `sshConfigs` entry**

`sshConfigs` supplies administrator-defined SSH connections to Code in Claude Desktop on 3P (third-party). For a connection from this list, the app does not first ask the user to confirm the host. SSH's own host-key checks still apply, so a first connection to a host missing from the user's `known_hosts` may ask the user or fail. While `disableDesktopLocalSessions` is on, turning off on-device Code sessions, new sessions default to the first SSH connection in the user's list, which can be one of these.